**Will both the draft and the outcome appear?**

Usually they will, though not always. After the requests "Deploy main to staging." and "While that runs, draft the release note.", you can expect text covering the release note draft and how the deploy turned out, but a given run may not hold both. That text comes from the `claude-opus-5-6` agent in the async tools tutorial for Claude Managed Agents (beta), and the tutorial's Python program prints it from `agent.message` events.